**Q: Is `numMatches` from `Grep` the number of occurrences of my regex? A line with two hits seems to count once.**

Normally it counts lines, not occurrences. In the Python Agent SDK, the `Grep` tool includes `numMatches` in count mode (`output_mode` set to `"count"`), where it gives the total number of matching lines. The exception is when the `multiline` input is True and the pattern can match a line break; with both conditions met, `numMatches` is the total number of matches.

Content mode (`output_mode` set to `"content"`) reports a different key, `numLines`, which is the number of lines in the `content` string. Use `numLines` for content results and `numMatches` for count results.